Kwame's tutoring app shows an attendee list that never changes after the page loads. Students come and go and switch their cameras on, and the screen stays frozen.

His code has to listen for events. In the Zoom Video SDK for Web, every event is subscribed through `client.on()`, with a callback that receives a payload. The singleton hierarchy guide in the Zoom plugin, in Anthropic's knowledge-work-plugins repository, lists four session events and three video events:

```javascript
// Session events
client.on('connection-change', (payload) => { ... });
client.on('user-added', (payload) => { ... });
client.on('user-removed', (payload) => { ... });
client.on('user-updated', (payload) => { ... });

// Video events
client.on('peer-video-state-change', (payload) => { ... });
client.on('video-active-change', (payload) => { ... });
client.on('video-capturing-change', (payload) => { ... });
```

For the attendee list, Kwame subscribes to `user-added`, `user-removed` and `user-updated`; for classmates' cameras, he uses `peer-video-state-change`.